A request that removes a workspace from a telemetry destination in the Claude API may carry a version string and a set of beta values as headers, and neither is required. The string goes in `anthropic-version`; the array of AnthropicBeta values goes in `anthropic-beta`. Both apply to `DELETE /v1/organizations/telemetry_destinations/{destination_id}/workspaces/{workspace_id}`, the beta endpoint known as Remove a Telemetry Destination Workspace.